**How many iterations an Outcome gets**

Three iterations is the usual allowance, twenty is the ceiling, and 5–10 is the range reserved for harder cases. Moving up from three is justified only if the task is truly difficult to get right and the founder can accept what each run costs. These numbers govern the `max_iterations` field of a Claude Managed Agents Outcome (a task plus the rubric it is graded against), as configured by the launch-your-agent skill.